**CHANGELOG.md of the browser-use-demo quickstart**

`browser-use-demo/CHANGELOG.md`, in the anthropics/claude-quickstarts GitHub repository, is titled "Modifications to Microsoft Playwright Source". It tracks all modifications made to files derived from or inspired by Microsoft Playwright source code. The quickstart it belongs to is a reference implementation of browser automation with Claude using Playwright. Three files have entries, each with a modification date and a description of the changes:

```
browser_use_demo/browser_tool_utils/browser_dom_script.js
browser_use_demo/browser_tool_utils/browser_element_script.js
browser_use_demo/tools/browser.py
```